An operations agent has a slow custom tool that searches an internal catalog and returns `tool_reference` blocks. The developer would like to reply "still searching" at once and send the references when the search completes.

Async tools on the Claude API normally allow that pattern: a running result (`"status": "running"`) answers the call right away, and late results follow under the same `tool_use_id`. Their `content` obeys the same rules as any `tool_result` block, with one exception that affects this tool. Neither a running result nor a late result can contain `tool_reference` blocks.

For the catalog search, the application waits until the tool has finished and then sends the `tool_reference` blocks in one final result, which is the call's first result. Because async is chosen per call, the agent's other slow custom tools can still be answered with running results.